An account director looks after several client companies, and each has its own workspace, its own data accounts and a few properties. Before the quarterly review, he needs to know what belongs to whom and which items may be reported together.

The `business-context-account-mapping` skill addresses this. It is one of the 12 skills in Business Context Skills - Automations.app, a plugin in the Claude marketplace. The plugin's listing says that the skill builds "a safe mapping of businesses, client workspaces, source accounts, properties and permitted reporting groups."

Those five kinds of item match his question. Businesses, client workspaces, source accounts and properties cover what belongs to whom, and permitted reporting groups cover what may be reported together. To get the skill, he uses the "Add to Claude" link on the plugin's marketplace page.